**Plausible but incomplete answers score as wrong**

A sensible answer on evaluating a ticket classification system suggested robustness, explainability and adaptability and spoke loosely of cost and speed. It failed, because the reference named 95th percentile response time and average cost per classification. Covering only one of two key decision factors led to the same result on a chain of thought question. Missing a critical element of the reference is the failing condition that Claude 3.5 Sonnet applied as LLM judge in the recorded end-to-end evaluation of the Claude Cookbook "Retrieval augmented generation" guide (July 2024).